The memory tool deserves consideration whenever a Claude API agent must retain something beyond a single session. With Claude 4 and later models, it can maintain project context across multiple agent sessions. It also lets lessons from past interactions, decisions and feedback be applied to new tasks, and it supports building a knowledge base over time. Claude does this through files that persist between sessions in storage run by the application.